A developer searching for a place to declare screen width and height in this tool entry will not find one:

```json
{"type": "computer_toolset_20260801"}
```

Sizing is left to the application. On a very large monitor, it shrinks each capture before sending and converts Claude's coordinates back before acting. Skipping the shrink leads to rejection with a validation error, for `zoom` output as much as for `screenshot` output, because the Claude API does not reduce images returned to the computer use toolset.